Felix maintains a Model Context Protocol (MCP) client library that connects to some servers over HTTP and to others over STDIO. For HTTP servers, his code uses a GET endpoint to receive messages that aren't tied to any request. While upgrading to protocol version 2026-07-28, he looks for that endpoint's current equivalent.

The equivalent is the `subscriptions/listen` request. In the MCP 2026-07-28 specification it replaces the previous HTTP GET endpoint and ensures consistent behavior between the HTTP and STDIO transports. The client sends it as a JSON-RPC request with `method: "subscriptions/listen"`, which opens a long-lived channel for notifications outside the context of a specific request.

For servers on 2026-07-28, Felix swaps his GET logic for this request and uses it on both transports. He names the notification types he wants in `params.notifications`, since the server MUST NOT send types the client didn't request.